Two tokens take part when software running on Azure reaches Claude with its Microsoft Entra identity. Microsoft Entra ID issues the first, a JSON Web Token (JWT), which the workload shows to Anthropic. Anthropic supplies the second in return: an access token with a short life whose value begins `sk-ant-oat01-`, used for the actual Claude API calls. The swap happens at runtime through `POST /v1/oauth/token`, and the mechanism is called Workload Identity Federation (WIF).